**Q: How do I tell from the Compliance API that our org applied to a verification program, and which one?**

Query the activity feed at `GET /v1/compliance/activities` and look for activities whose type is `verification_program_application_created`. Each one records that an organization applied to a verification program. The program itself is identified by `program_slug`, a string field on the activity.

You can narrow the feed with the `activity_types[]` query parameter, which filters activities by type and cannot be combined with `exclude_activity_types[]`. Besides `program_slug`, the activity has an `actor` and the optional fields `id`, `created_at`, `organization_id` and `organization_uuid`.